The IT manager at a ticket-resale business doesn't write scripts. A developer has built a receiver for Anthropic's bucket alerts and handed over its URL, and the manager wants to register it from a browser.

Organization webhooks, a Claude API beta, can be managed in the Claude Console as an alternative to the Admin API. This requires the `admin` organization role, and it covers endpoints for two groups: encryption key events and customer-owned storage events. Bucket alerts belong to the second group.

The manager opens the Webhooks page at platform.claude.com/settings/webhooks, selects the **Organization** tab, and creates the endpoint there. The Console displays the signing secret, which the receiver needs to verify deliveries, a single time: when the endpoint is created or when its secret is replaced. The manager should store it securely before leaving the page. A lost secret means replacing it and updating the receiver right away.